**I assumed Claude had its own copy of the simulator. So if I tap around in the pane, it doesn't affect Claude, right?**

It does affect Claude. In Claude Code Desktop's iOS Simulator pane (public beta, macOS), you and Claude drive the same simulated device, so your taps change the app state that Claude sees. You can put that to use: when you want Claude to check a specific screen, such as a settings page several taps deep, tap through to it yourself and then ask. Hold off tapping while the **Claude is using this device** badge shows above the screen.